Confirmation that a Managed Agents session is permanently gone comes back in the response to the Claude API's beta Delete Session call (`DELETE /v1/sessions/{session_id}`). The response reports the constant `"session_deleted"` in its `type` field and names the removed session in `session_id`. A third field, `id`, is still present but deprecated, so `session_id` is the one to use. The object with these three fields is called `BetaManagedAgentsDeletedSession`.